**AgentCore Gateway: ARN, credentials, tool names and later additions**

An AgentCore Gateway serves as the MCP server for an agent in Claude Managed Agents on Amazon Bedrock (beta). The agent refers to it by Amazon Resource Name (ARN), not by server URL. The gateway keeps the credentials for its tools and decides what the tools are named. Its tool list can also grow after the agent is defined. The MCP toolset's permission policy extends to those later tools, which means that under `auto` they can run without your approval.